**Side by side: stripping blocks versus `drop_block` on the Claude API**

Once the Claude API rejects a request with the 400 error "The block is bound to a different conversation", sending that history again produces the same failure. Repairing the code that edited the history doesn't help either while the edit remains in it. Two recoveries exist.

| | Strip blocks yourself | Set `drop_block` |
|---|---|---|
| Beta header | None | `thinking-binding-controls-2026-08-01` |
| What changes | The messages you send | The `thinking` field |
| Later requests | Keep the stripped blocks out | Send header and setting every time in that conversation |

**Stripping.** Take `i` and `j` from the `messages.{i}.content.{j}` position in the error. Remove that block and every later `thinking` or `redacted_thinking` block, through the end of the history. In Python:

```python
def strip_from(messages, i, j):
    for m, msg in enumerate(messages):
        if m < i or isinstance(msg["content"], str):
            continue
        msg["content"] = [
            b for c, b in enumerate(msg["content"])
            if (m == i and c < j)
            or b["type"] not in ("thinking", "redacted_thinking")
        ]
```

Save the result as the stored history, then retry.

**The beta setting.** Send the beta header and set `thinking.block_binding.prefix_mismatch_behavior`:

```json
{
  "thinking": {
    "type": "adaptive",
    "block_binding": {"prefix_mismatch_behavior": "drop_block"}
  }
}
```

Claude Sonnet 5.5 and Claude Haiku 5.5 support `block_binding` only together with `thinking: {"type": "adaptive"}`. Forgetting the header causes a second 400 `invalid_request_error`, this one ending in `block_binding: Extra inputs are not permitted`. Resolve that error by adding the header, turning thinking on, or removing the field.